**Q: I heard Delivery Hero's engineers could choose among models and mostly ended up on Claude. True?**

Yes, according to the Claude case study on Delivery Hero, which gives two pieces of evidence. The first is a survey of the company's CTO group, in which the Claude setup received nine votes and the next closest alternative received two. The second is usage data from LiteLLM, the proxy that Delivery Hero placed in front of Google Cloud to route engineers to models from their preferred coding tools. The case study reported that Claude models accounted for roughly 95% of all LiteLLM requests. That figure covers Delivery Hero's central engineering teams specifically.